**Which part of GitLab actually runs the Claude agents?**

The part you are looking for is GitLab Duo Agent Platform. According to GitLab's listing on the Claude Marketplace, Duo Agent Platform lets teams orchestrate Claude-powered AI agents across the full software lifecycle. To orchestrate here means to coordinate and direct the agents' work, and the lifecycle is the span the listing describes as running from planning through deployment. The same listing names a second component, GitLab Orbit, with a different job: it keeps those agents grounded in the team's repo data, dependencies, and current project context. Orchestration of the agents is what the listing attributes to Duo Agent Platform.